Dmitri is a backend engineer new to language models. On his first evening with the Claude API he tried to wire a clock lookup, a date calculator and a notification scheduler into a reminder assistant all at once. The assistant misbehaves, and he can't tell which piece is at fault.

Claude Academy's "Building with the Claude API" course takes a different order in its reminder project. It implements the custom tools, the capabilities a developer builds for Claude to call, one at a time, starting with the simplest. The reason given is to understand how tool calling works before building more complex functionality. The project's three tools are get the current date time, add duration to date time, and set a reminder. Dmitri can set two of his pieces aside, get the simplest one working with Claude, and add the others in turn.